Marisol, a security engineer at a logistics firm, was asked to let the company's Slack assistant through a locked-down Google Cloud project. One firewall-style rule worried her because it had to be open to "any identity," and she wanted to narrow it.

That rule belongs to a Claude Tag Google Cloud identity connection, in which Claude trades a short-lived identity token at a workload identity pool and stores no service account key. If the pool's project sits inside a VPC Service Controls perimeter that restricts `sts.googleapis.com`, the token exchange needs an ingress rule, and Google requires that rule to allow any identity (`ANY_IDENTITY`). As a result, anyone can send a token to any workload identity pool in that project. Sending a token doesn't mean it is accepted: each pool's provider still decides which tokens to accept, so Marisol's control lies in the providers.